**Applying usage fixes with the `f` key in Claude Code**

To act on Claude Code's usage warnings, press `f`, which applies the suggested fixes. Since the 2.1.305 release of October 20, 2026, every such warning has been written as a single-line fix that identifies its origin. VS Code and `/doctor` display identical fixes, and the command whose warnings were reworked this way is `/usage`.